`inference_geo` in Claude Managed Agents (beta) is a residency and compliance control with a narrow scope: it sets where an agent's tokens are processed. It says nothing about what the agent can read or where its data is stored. Storage geography is governed by `workspace_geo`, a separate workspace setting that is immutable. Taken together, the two settings answer the questions a compliance review asks.